The phase 2 planning prompt in "How We Claude Code," a workshop sample in Anthropic's cwc-workshops GitHub repository, ends with this request to the AI:

```
Explore 4 different designs, and create a set of HTML files with important screens for each.
```

It asks for two things: 4 distinct designs for the app, and HTML files showing the important screens of each one. According to the workshop README, the result is four divergent visual design directions, each rendered as static HTML mockups for side-by-side comparison.